The progress bar that Hannah built for a survey-coding job has shown zero successes for hours. She divides succeeded requests by the total and suspects that her 5,000 submissions to Claude are stuck.

The numbers come from `request_counts` on the batch object of the beta Message Batches API (`POST /v1/messages/batches`), and they are behaving as designed. This field tallies the batch's requests by status, under keys such as `processing`, `succeeded`, `errored`, `canceled` and `expired`. Requests start as `processing` and move to one of the other statuses only once processing of the entire batch ends, so the tallies do not suit a gradual progress bar. The values always sum to the total number of requests in the batch, which is 5,000 in her case. Hannah can show `processing_status` while the batch runs, then use `request_counts` for the final breakdown after processing ends.